AWS AI Factories let customers run Claude on premises, meaning in their own data center. Customers get access to Claude's family of models there, on infrastructure that AWS builds and operates. Anthropic says that Claude via AWS AI Factories, along with Claude Managed Agents for Amazon Bedrock, gives customers more choice in how they build agents and where they deploy Claude.